**Writing a Cowork prompt**

A Cowork prompt should describe the end state you want. From that description, Claude plans the steps, and when parts of the workflow are independent of each other, it runs them in parallel. For vendor onboarding, a prompt might say that each new vendor needs an NDA (non-disclosure agreement) and an MSA (Master Service Agreement) made from templates, an onboarding form filled out, and its information added to the tracker spreadsheet afterwards.